**Programmatic tool calling: mechanism and reported result**

Programmatic tool calling on the Claude API executes tool calls from code, so Claude's context receives only the filtered result instead of each step's output. It fits chained calls whose intermediate results don't matter to the final answer. Its documentation reports 24% fewer input tokens on agentic search benchmarks, along with a higher score. That figure is a directional measurement from those benchmarks, and a project's own eval establishes what the saving is for its workload.